**Q: Our company makes AI products and also uses off-the-shelf AI tools internally. Can I just answer "both" in the AI Governance plugin's setup interview and move on?**

Not quite. The cold-start-interview skill of the AI Governance plugin (ai-governance-legal, in Anthropic's claude-for-legal repository) tells Claude not to let you skip the builder/deployer question. A builder is a company that builds AI products, and a deployer is one that uses off-the-shelf AI tools. "Both" is a possible answer, but the skill then has Claude get specific about which side creates the larger governance obligation right now. The skill gives a practical reason: the plugin's skills work differently depending on the answer. Come to the interview ready to say which role weighs more today.